"A complete guide to building skills for Claude," released by Anthropic on January 29, 2026, teaches readers how to create skills, the workflows that Claude is taught once and applies consistently. It sets out technical requirements and best practices for skill structure. It presents patterns for standalone skills and MCP-enhanced workflows, along with patterns that have worked across different use cases. The guide also covers common troubleshooting patterns and explains how to test, iterate on and distribute skills.